Tomasz has written Python for years and is making his first C++ program on Windows, a small tool built on the Zoom Meeting SDK. He is used to fetching libraries with one command and wonders what the equivalent is here.

In the Zoom plugin, a partner-built Claude plugin in Anthropic's knowledge-work-plugins repository, the Meeting SDK Windows reference names vcpkg as the required tool and describes it as a package manager for C++. It gives four PowerShell commands:

```powershell
git clone https://github.com/Microsoft/vcpkg.git C:\vcpkg
cd C:\vcpkg
.\bootstrap-vcpkg.bat
.\vcpkg integrate install
```

Tomasz clones the repository into `C:\vcpkg`, moves into that folder, runs the bootstrap script and finishes with `integrate install`. Keeping the `C:\vcpkg` location matters if he follows the rest of the reference, because its Visual Studio template points at include and library folders under `C:\vcpkg\packages`.